One publishing house runs so many manuscripts through an indexing tool that its Claude usage outweighs its flat subscription fee. The tool's founder would prefer that the publisher's own Claude organization pay for those requests.

Claude Platform OAuth, a Beta Service that might not be suitable for production use, offers this through the `billing:attribution` scope. It creates a connection that lets an app bill a customer's Claude organization for the Claude API requests that the customer directs the app to make. In the authorization request sent to `https://auth.claude.com/v1/oauth/par`, `scope` is either `billing:attribution` alone or `billing:attribution offline_access`. The second form also gives the app a refresh token. If `org:billing_attribution` appears in older code, note that it is deprecated, and use `billing:attribution` instead.